A project coordinator at an engineering firm hears that IT has tightened the rules on linking outside services to Claude. She wanted to connect her personal Gmail to her work Claude account, and she now assumes that the attempt will fail.

It won't be stopped by the Claude Enterprise setting her company turned on, "Restrict verified-domain connectors to your enterprise." That setting works in one direction. It blocks Claude accounts outside the Enterprise organization from connecting supported services using an email address on the company's verified domains. It doesn't restrict connections the other way, so people in the Enterprise can still connect services for personal use, such as a personal Gmail account, to their Enterprise Claude account. What it would block is her connecting work Gmail from a personal Claude account.